**What Programmatic Tool Calling does about large tool results**

Programmatic Tool Calling (PTC) on the Claude API lets Claude write code that calls tools inside the Code Execution environment. That code can strip out irrelevant data before anything reaches the model's context window, for example by grepping for key information in large, noisy files. Regular tool calling works differently: a large tool result goes back into the model's context and is counted as input tokens. By filtering results in code first, PTC can dramatically reduce token consumption.